A pricing table, a recorded eval or benchmark result, or model-specific billing behaviour can be a documented reason for a file to stay pinned to a superseded Claude model, one still served although a newer model exists in its family. In that case the reviewer only notes the pin and continues. Without such a reason, the advice is to update to the family's latest model. Claude applies this rule when running `model-check` in the anthropics/claude-cookbooks repository.